A small aerospace subcontractor has hired its first quality coordinator. His customer wants a formal response to a nonconformance, and he wonders whether an AI-drafted report will come out in the layout the customer expects or in some generic one.

The root-cause-capa skill in the Claude for Manufacturing plugin addresses this directly. An 8D, the eight-discipline problem-solving report, goes to a customer against a contractual format, so the skill tells Claude to use the plant's or the customer's own 8D template. That template is captured during `onboarding`, the plugin's setup skill, which starts when the user says "set us up" and takes a drop of whatever documents the plant has to hand. The coordinator's practical step is to make sure the plant's or customer's 8D template is captured during `onboarding`, so the draft follows the form the contract calls for.